**Making qualitative statements traceable too**

Traceability in an earnings preview applies to statements in words just as it does to figures. A remark about what management said is wrapped in an anchor with the class `data-ref`, whose `href` points to the appendix row documenting where it came from:

```html
<a href="#ref-25" class="data-ref">management flagged tariff headwinds as the primary margin risk</a>
```

Numbers get the same kind of tag, so that each fact in the report can be followed to an appendix entry. The rule and this sample markup are from earnings-preview-single, a skill in the partner-built S&P Global plugin in anthropics/financial-services.